**Alternatives to an API key on Claude Platform**

Proving identity to Claude Platform does not always involve an API key. An iOS or macOS app sending requests to `api.anthropic.com`, for example, can ship with no key and have each installation show that it is an unmodified build of the registered app. That method is App Attest, available through the beta Claude for Foundation Models Swift package on the OS 27 betas. A developer deciding how to authenticate can compare it with three other options that Claude Platform offers: API keys, Workload Identity Federation, and CLI sign-in.